`group_type` disappeared from several Admin API responses in Claude API version `2026-10-21`. Organization rate-limit entries, workspace rate-limit entries, and the response to setting a workspace's rate limits all stopped returning it. Callers that send `anthropic-version: 2026-10-21` should read `group.type` in its place in each of those three locations.